Launching the Python sample chatbot Eva, a Claude-based insurance assistant, takes one command:

```bash
streamlit run app.py
```

The command opens a chat interface built with Streamlit, a Python framework, and the chatbot's functions are called from within that environment. A developer who has reached this point has test-deployed the code and still has work to do before live use. Deploying Claude as a real-time support chatbot has a further requirement that the Streamlit setup does not meet: the chatbot needs an API service.